A mobile developer named Hana set up a Command+E shortcut in Claude Code on her Mac. It fires in one terminal app and does nothing in the other one she uses.

The difference lies in the terminals. In Claude Code keybindings (`~/.claude/keybindings.json`), the names `cmd`, `command`, `super` and `win` form one modifier group, and that group is detected only when the terminal reports the Super modifier. Terminals supporting the Kitty keyboard protocol or xterm's `modifyOtherKeys` mode are examples that do. Most terminals never send it.

For a shortcut that should work everywhere, Hana switches to `ctrl` or `meta`, where `meta` is Option on macOS and Alt on Windows and Linux. In the `Chat` context, the main chat input, she writes:

```json
{
  "bindings": [
    {
      "context": "Chat",
      "bindings": {
        "meta+e": "chat:externalEditor"
      }
    }
  ]
}
```